**How long can I keep an `org:admin` token in my shell?**

*I thought OAuth tokens from `ant` behaved like API keys, so I exported one this morning for Anthropic's Admin API and expected it to last. Do I need a new profile when it stops working?*

Interactive `org:admin` tokens are short-lived. The sign of an expired one is a 401 from the Admin API, and the fix is to repeat the export against the same profile:

```bash
export ANTHROPIC_AUTH_TOKEN=$(ant auth print-credentials --profile admin --access-token)
```

Keep `ANTHROPIC_BASE_URL` unset when you do this, so a proxy or gateway named there doesn't get the token. `ANTHROPIC_API_KEY` should also stay unset in that shell, since the SDK and CLI use the API key when both variables are present.